**First time using the Anthropic Python SDK for admin work. Which key and which method do I need to drop a channel from Claude Tag?**

Put your Enterprise Admin API key in the `ANTHROPIC_API_KEY` environment variable, then pass the channel's `slch_` ID to the `delete` method:

```python
import anthropic

client = anthropic.Anthropic()

deleted = client.beta.organization.claude_tag.slack_channels.delete(
    "slch_011CZkZmRt4vNq8sHbYw2KdX"
)

print(deleted.slack_channel_id)
```

Replace the sample ID with your own. The printed `deleted.slack_channel_id` is the ID of the channel that was removed.

Be careful before running it, because the removal is irreversible. The API also usually refuses while Claude is on in the channel, so set `enabled` to `false` first. The Claude Tag API is in beta and open to Claude Enterprise organizations only.